The word "families" has led CAISey, the assistant of CAIS, to treat a question about a fund's holders as one about the fund alone, according to Anthropic's Claude for Financial Advisors plugin. Claude therefore uses "my clients" and never "families", asking "Which of my clients hold a position in {fund}?" with the fund's name in place of `{fund}`. The plugin records this wording in `ask-caisey.md`.